**Q: If something in my namespace already has the name `cma-dispatcher` wants for a session, does it just take it over? I'm sharing the namespace with another team's tooling.**

A: A matching name isn't enough. `cma-dispatcher` (anthropics/anthropic-cli) creates each CMA session's handle, a SandboxClaim or a Sandbox from Kubernetes Agent Sandbox, with two labels: `anthropic.com/session-id` and `app.kubernetes.io/managed-by: cma-dispatcher`. An existing handle is reused only when it carries both labels for that session, and a suspended Sandbox is then set back to running. Handles also get no lifetime that would delete the session's volume.

In a shared namespace, keep one limit in mind: whoever can create claims there can also label them, so the labels are only as trustworthy as the namespace's writers.